**Mailopoly includes Slack and WhatsApp messages for everyone by default, right?**

Not by default. The Mailopoly plugin's listing in the Claude marketplace attaches a condition: the connection covers those messages once business channels have been added to your plan. With business channels added, the listing says, the same single connection that gives an AI assistant your email accounts also covers your Slack, Teams, WhatsApp, Instagram, Messenger, TikTok and X messages. That makes seven messaging and social services in all. If the assistant needs to see Slack or WhatsApp through Mailopoly, check first whether your plan has business channels on it.